A finance director is told that a regional manager at a supplier will sign a renewal, and she is unsure that he is allowed to commit his company. She also recalls signed contracts that nobody could find later.

Two tips in the /signature-request skill, from Anthropic's Legal Productivity Plugin, address these worries. "Verify authority" advises making sure that each signer is authorized to bind their organization. "Keep a copy" advises that executed copies, meaning the signed versions, should be filed in cloud storage or the CLM (contract lifecycle management system) immediately after execution. The skill writes those two locations as the placeholders `~~cloud storage` and `~~CLM`.

For the renewal, this means confirming the authority of every signer, the regional manager included, and filing the executed copy in one of those locations as soon as signing is complete.